After a submission to Anthropic's directory is listed and people begin adding it in Claude, its builder usually wants to know whether anyone uses it. The directory is Claude's built-in catalog of plugins and connectors, and it lists plugins (installable packages that can hold skills, connectors and more) as well as connectors to MCP servers. Whichever of the two was published, the place to look up usage for the directory listing is the developer portal.